**Sorting user profiles by name and reading external user data in Java**

Listing user profiles in name order became possible in the Anthropic Java SDK on 2026-09-01, when release 2.60.0 introduced `order_by=name`. That release also put `external_user_onboarded_at` on user profiles. Nine days later, on 2026-09-10, release 2.62.0 extended profiles again and brought a new beta value, `user-profiles-2026-09-04`. The field it added was `external_user_details`.